**Which cap wins when a developer belongs to several groups**

If a developer is in two capped groups on a Claude apps gateway, the tighter group cap for that period applies by default. A cap set for that specific user outranks both. With no user or group cap for the period, the organization's default applies, and with no default either, spending is unlimited. This lookup happens separately for daily, weekly, and monthly caps. To make the least restrictive group cap win instead, set `admin.group_limit_mode: max`.